Which secret does the new job need? A developer at a used-textbook exchange is planning two scheduled tasks for the company's Claude Console organization: one exports the networks permitted to call Claude, and the other rewrites them when hosting changes. She hopes to reuse one existing Console Admin API key for both.

With the IP allowlist Admin API (beta), the key covers only the first task. In a Claude Console organization, the list can be read with a Console Admin API key, a personal key, a service account key, or an access token with the `org:admin` scope. A personal or service account key should not be scoped to a workspace, and its linked account should have the admin role. Replacing the list is done with an access token. The rewrite task therefore supplies a token in `ANTHROPIC_AUTH_TOKEN`, with `ANTHROPIC_API_KEY` unset, for the Python SDK to send.